# Design note: an order classifier in Rust whose schema comes from an OpenAPI spec

**Context.** Our service asks `claude-opus-5-6` to summarize order emails. The output shape is already defined in an OpenAPI spec, so we send it as a raw JSON schema (plain JSON, not derived from a Rust type) through structured outputs, which make Claude's response follow the schema.

**Request.** The Claude Rust SDK keeps `JsonOutputFormat`, `MessageCreateParams`, `MessageParam`, `Model` and `OutputConfig` in `anthropic::types::messages`. `Client::from_env()?` creates the client. The schema is written with the `json!` macro from `serde_json`, wrapped by `JsonOutputFormat::new`, and attached to the builder through `.output_config(...)`.

```rust
use anthropic::{
    Client,
    types::messages::{JsonOutputFormat, MessageCreateParams, MessageParam, Model, OutputConfig},
};
use serde_json::{Value, json};

#[tokio::main]
async fn main() -> anthropic::Result<()> {
    let client = Client::from_env()?;
    let format = JsonOutputFormat::new(json!({
        "type": "object",
        "properties": {
            "product": { "type": "string" },
            "gift_wrap": { "type": "boolean" },
        },
        "required": ["product", "gift_wrap"],
        "additionalProperties": false,
    }));
    let params = MessageCreateParams::builder()
        .model(Model::ClaudeOpus5_6)
        .max_tokens(1024)
        .messages([MessageParam::user("Summarize this order: one desk lamp, gift wrapped.")])
        .output_config(OutputConfig::new().format(format))
        .build();
    let response = client.messages().create(params).await?;
    let order: Value = response.parse_output()?;
    println!("{order:#}");
    Ok(())
}
```

**Parsing.** We call `response.parse_output()?` and receive a `serde_json::Value`. No code searches the content for a text block or decodes it manually.

**Schema cleanup.** Definitions copied from the spec get `additionalProperties: false` on each object and lose keywords outside JSON Schema, such as OpenAPI's `nullable`. Unsupported features cause a 400 error. When a definition carries a constraint that the API does not support, such as `minimum`, we run the schema through `anthropic::json_schema::transform()` before sending, which moves that constraint into the field's description.